A newsroom tool has one agent coordinating several fact-checking agents, and editors want to see which are busy. The developer planned to open a separate stream per helper just to track activity.

In Claude Managed Agents (beta), `session.thread_status_running` means a session thread began executing. In multiagent sessions, child-thread transitions are also cross-posted to the primary stream, so the developer can see them there. Every session emits this event for its primary thread, so seeing it does not prove that a helper exists.

Two related events fill out the display. `session.thread_status_idle` means a thread finished its turn and is awaiting input, and it includes `stop_reason` (`stopReason` in Java and PHP, `StopReason` in C# and Go). `session.thread_status_rescheduled` means a thread hit a transient error and is retrying automatically.